A long-running job built on the Anthropic SDK or the `ant` CLI keeps its federated Claude access without renewal logic of its own. Ahead of expiry, the client rereads the workload's identity token and swaps it for a new access token, just as it did on the first request. A job that calls the Admin API with curl has to trade its JWT for a short-lived `org:admin` token itself and send it as `authorization: Bearer`. Both routes rely on the Workload Identity Federation token exchange.